`tool_use_id` is the field that links a server tool's result block to its `server_tool_use` block in the Claude API. A `server_tool_use` block records a call to a tool that Anthropic runs, and its position in `content` does not determine which result belongs to it. This matters when Claude calls a server tool and a client tool (one your code runs) in the same turn: the call is in the first response, the result is in the second, and the second response does not repeat the `server_tool_use` block.